**Latest Mythos model: 5.1, or is there something newer?**

There is something newer. Claude Mythos 5.2 is the current Mythos model, and Claude Mythos 5.1, released September 1, 2026, no longer holds that position. Mythos 5.1 is still Active (verification required), meaning verified organizations can keep using it, with retirement no sooner than September 1, 2027. If you already have code on `claude-mythos-5-1` and want to move forward, Anthropic publishes a migration guide that covers what changes when going from Claude Mythos 5.1 to Claude Mythos 5.2. Mythos 5.2 also has its own overview page with specs and resources.